Diego has inherited the Android app of a regional bus company. Every link in its Zoom virtual agent is opened through a small command message, and he wonders whether to keep building on that approach. The message begins like this:

```
{"cmd":"openURL"...}
```

The Zoom plugin, a partner-built Claude plugin in Anthropic's `knowledge-work-plugins` repository, advises against it. The Android troubleshooting page of its virtual-agent skill labels the `openURL` path as deprecated and says to avoid relying on that command as the primary flow.

What the page prefers has two parts. The link is opened with an anchor (an ordinary HTML link) or with `window.open`, and this is combined with a native interception policy, meaning rules in the Android app for catching those links. Diego therefore moves his main flow to anchors or `window.open` and defines the interception on the native side.